A developer on a real-estate listing tool requests the history of her agent's run. The response headers arrive, and then nothing completes. She has spent an afternoon adjusting timeouts and connection settings with no change.

In Claude Managed Agents, the paginated events endpoint is a plain GET that returns immediately, so hanging after the headers is not normal for it. There are two likely causes. One is that the code called the streaming endpoint by mistake, since the paths differ only in the final segment:

```
GET /v1/sessions/{id}/events          (paginated list)
GET /v1/sessions/{id}/events/stream   (long-lived Server-Sent Events)
```

The stream stays open by design, with periodic heartbeats, so code expecting a finished page would keep waiting. The other cause is a server-side stall. She should check which path was requested and report the hang instead of treating it as a client-configuration problem.